**`federated_actor` in a compliance review item**

`federated_actor` is the `actor` type that `GET /v1/compliance/review/items/{item_id}` (beta, in the Claude API's Compliance API) uses for a cloud identity that sent a message through Claude Models on Google Cloud (Anthropic managed) or Claude Platform on AWS. Its `provider` is `aws`, with `account_id` and `signed_principal`, or `gcp`, with `project_number`. On AWS, `subject` is the ARN of the caller's session, or of its IAM principal when there is no session. The caller may have chosen the session name, while AWS signed `provider.signed_principal`, the IAM principal's ARN.